**Q: My parser expects a bare value in `tool_use_result` for MCP calls made by subagents, but now it sometimes gets an object. Bug?**

This was a deliberate change. Version 0.3.232 of the Claude Agent SDK for TypeScript changed subagent MCP `tool_result` frames whose result carries `_meta` to emit `tool_use_result` in this shape instead of as a bare value:

```ts
{ content, _meta }
```

Main-loop frames already used that shape, so subagent frames now match them. The "sometimes" comes from the condition: the change applies to results that carry `_meta`. When you receive the object, read the tool's result from `content`, using the same handling you apply to main-loop frames.